**Pluto's Claude Tag rollout**

Pluto is the organization in Claude Academy's worked example of adding Claude Tag, the Slack beta on Team and Enterprise plans, to a Claude Enterprise deployment. Pluto gave Claude Tag only to units whose work already runs in Slack threads. Its spend owner set Claude Tag's limits alongside the existing caps. As the beta stands, Claude carries a channel's access no matter who talks to it, so Pluto kept the default that blocks Claude in channels with a guest present and left Claude Tag off for Payments & Trust, its regulated group. The risk owner signed that choice.